# Troubleshooting: Get Bundle Target returns 404 or 403

**Applies to:** the beta Claude Tag endpoint `GET /v1/organizations/claude_tag/bundles/{bundle_id}/targets/{target_id}` in the Claude API. A Bundle Target is the attachment of one Bundle to one Slack channel or Slack workspace.

## The response is 404

Two situations produce a 404 even with a real Bundle Target identifier.

- **The target belongs to a different Bundle.** When `target_id` identifies a Bundle Target of some Bundle other than the one in `bundle_id`, the call returns 404. Check that the two values in the path were paired correctly.
- **The target was detached.** After a Bundle Target has been detached, a request for it returns 404.

Look at the value itself as well. A proper `target_id` starts with `btgt_`, and the identifier of a Slack channel or workspace is never the right thing to put there. The correct value is returned by Attach Bundle and by List Bundle Targets, so compare what you are sending with what those endpoints gave you.

## The response is 403

This endpoint has four specific error codes, all of them carrying HTTP status 403:

- `api_key_scope_missing`
- `claude_tag_writes_not_enabled`
- `compliance_configuration_restricted`
- `organization_level_scoped_api_key_required`

Because they share a status, the status line cannot tell you which one occurred. Open the response body and read `error.details.error_code`, which holds the code.

## The response is some other error

Every method can also return the Claude API's general HTTP errors, and Get Bundle Target is no exception, so a failure may fall outside the cases above.